**Q: New to MCP here. A Beta extension I want to use has an "intended destination." What does that tell me, and can I count on it?**

It tells you which of two outcomes the extension is aiming for. Under SEP-3392, the Model Context Protocol's Extension Lifecycle proposal created 2026-09-25, a Beta extension names either Core or Stable. Core means promotion into the core specification: core protocol revisions will later define the feature, and its extension identifier will eventually stop being advertised. Stable means it remains an extension outside the core specification.

The label is there to help you decide how deeply to adopt the extension. Treat it as an expectation only, because the destination is not binding. Beta exists to gather the evidence that settles the choice.